Recording the ID, the stop reason and the output token count of a streamed Claude Messages API reply takes data from two separate Server-Sent Events. The `msg_...` identifier is available right away, in the first event, `message_start`:

```
data: {"type":"message_start","message":{"id":"msg_...","type":"message",...}}
```

The other two values come late. Waiting for the very last event does not yield them, because its data is only `{"type":"message_stop"}`. A stop reason like `"end_turn"` at `delta.stop_reason` and the count at `usage.output_tokens` both belong to the event just before it, `message_delta`.